**Worked example: an administrator's attestation as an OCSF event**

An administrator attests to the security control `mdm_chat_required_organization` with the value `completed`. Anthropic's Compliance API reports this as a Security posture activity of type `org_security_control_attestation_updated`, with an actor of type `user_actor`. The excerpt shows the class, actor and entity parts of the matching event in the Open Cybersecurity Schema Framework (OCSF) 1.6.0, with sample values.

```json
{
  "class_uid": 3004,
  "category_uid": 3,
  "metadata": { "profiles": ["host"] },
  "actor": {
    "user": {
      "uid": "user_01TuVwXyZaBcDeFgH2JkLmN4",
      "email_addr": "admin@example.com"
    }
  },
  "src_endpoint": { "ip": "192.0.2.34" },
  "http_request": { "user_agent": "ExampleBrowser/1.0" },
  "entity": {
    "type_id": 99,
    "type": "Security control attestation",
    "uid": "mdm_chat_required_organization",
    "data": { "status": "completed" }
  },
  "unmapped": { "actor": { "type": "user_actor" } }
}
```

Class `3004` is Entity Management, in category `3` (Identity & Access Management). It reports an operation on a managed entity, which here is the organization's attestation.

The `entity` object describes that attestation. Its `type_id` of `99` (Other) and its `type` label are constants. The activity's `control` supplies `entity.uid`, and `status` supplies `entity.data.status`. An activity that carries `review_date`, the attestation's end date, adds `entity.data.review_date`. One that carries `previous_status`, the value before the change, adds `unmapped.previous_status`. All four are copied as they arrive.

A profile is an optional OCSF attribute set, and `host` is listed because it is the one that carries `actor`. The activity's `actor.type` lands in `unmapped.actor.type`. The user's details spread across three objects: `actor.user_id` and `actor.email_address` become `actor.user.uid` and `actor.user.email_addr`, `actor.ip_address` becomes `src_endpoint.ip`, and `actor.user_agent` becomes `http_request.user_agent`. Those four apply to `user_actor` only. For a `system_actor`, `actor.service` maps to `actor.app_name` instead.